An open-source maintainer is finishing a chat bot that posts a team's weekly Claude spending into a channel. Her HTTP client still identifies itself with its library's generic name, and she wonders whether that is worth changing before release.

It is. Integrations built on the Usage and Cost Analytics API (beta) should set their own User-Agent header, which helps Anthropic understand usage patterns. The pattern is an app name, a version and a URL:

```text
User-Agent: YourApp/1.0.0 (https://yourapp.com)
```

She replaces the name, version and address with those of her bot and sends the header on calls to `GET /v1/organizations/analytics/usage` and `GET /v1/organizations/analytics/cost`. It goes alongside the headers that every request to this beta API needs: `anthropic-beta: analytics-usage-cost-2026-08-24` and an `anthropic-version` header.